**Q: I reused my `path` lookup for every memory command and got a KeyError when Claude tried to change a filename. What does that call look like?**

The `rename` command of the Claude API memory tool (`memory_20250818`) carries two paths, `old_path` and `new_path`, in place of `path`:

```json
{
  "command": "rename",
  "old_path": "/memories/scratch.txt",
  "new_path": "/memories/decisions.txt"
}
```

It renames or moves a file or a directory. On success, the recommended return is `"Successfully renamed {old_path} to {new_path}"`.

While you fix the lookup, add a guard to your client-side handler: reject a `rename` whose `old_path` is the `/memories` root, since the tool description tells Claude that it cannot rename that directory. Path validation applies to every path in every command, so check both fields.